`AppendMessages` on the Go tool runner (beta) for the Claude API neither takes over the loop nor stops a tool function. Go has no take-over, the technique some other SDKs offer for denying a call by sending the assistant message and a `tool_result` for each call yourself. An approval gate on the Go runner belongs in the tool's handler, which returns a "user declined" result rather than executing. The alternative is a manual agentic loop, the recommended approach whenever a person must approve calls.